The `settings` field of a `BetaClaudeCodeRBACGroupManagedSettings` object holds an RBAC Group's Claude Code managed settings document as a map. It is `null` when the document can no longer be read, and replacing the document fixes that. The Claude API returns this object from the Get RBAC Group Claude Code Managed Settings endpoint, part of the Claude Code Managed Settings API, which is in beta and limited to Claude Enterprise organizations.